A business analyst maintains a hand-made lookup table that matches organization IDs to names and billing accounts for his Claude for Government cost report.

The response already carries that information. When a tenant usage key (beta) reads the Analytics API, the response adds `group.organization_id`, which is `null` unless the request groups by organization, and an `organizations` list. That list has every organization the request covers, including those with no usage and excluded ones:

```json
{
  "id": "org_00000000-0000-0000-0000-000000000000",
  "name": "Field Services",
  "deactivated": false,
  "billing_account_id": "proc_00000000-0000-0000-0000-000000000000",
  "billing_account_name": "Operations",
  "included": true,
  "excluded_because": null
}
```

He can match `group.organization_id` to `id` for the name. The two billing fields show the account that the organization uses today. Earlier usage may have been billed to another account, so historical attribution needs care.